**Claude Science notification-area icon on Windows**

The notification-area icon of the Claude Science desktop app sits in the Windows taskbar and remains there after the app's window is closed, because closing the window leaves the app running. Clicking the icon reopens the window. Choosing **Quit Claude Science** from the icon's menu stops the app. The desktop app has closed as a product: access ended on December 16, 2026 (January 8, 2027 for Enterprise), and Claude Science is now in Claude.